**Checks that code can run, eyes can see or a grader can count**

Code can confirm that "The output file is valid JSON". A grader can look at an image and see whether "The bar chart has labeled axes". Anyone can count whether "The report includes at least 3 recommendations". Statements like these, which are programmatically verifiable, specific and observable, or countable, make good assertions in an Agent Skill eval, where an assertion is a verifiable statement about what the skill's output should contain or achieve.